Before calling the Claude API's beta endpoints that add, list or remove a service account's workspaces, a caller has to obtain the right credential, because Admin API keys are rejected. One route is a workload identity federation rule, abbreviated WIF. The other is the following command:

```
ant auth login --scope org:admin
```

Either route yields what these endpoints demand: an OAuth access token with the `org:admin` scope.